"Who ran up this bill?" asks the finance lead at a solar-panel installer, where engineers, analysts and customer support all call the Claude API. Nobody can say, and support staff can reach more than their ticket tools require.

Giving each department a workspace on Claude Platform addresses cost allocation and access control together. A workspace is a section of an organization with its own members, Developer API keys and limits. The engineering team could have developer access, the data science team its own API keys, and the support team limited access for customer tools.

Arrangements like this depend on workspace roles and API keys. Both work differently on Claude Models on Google Cloud (Anthropic managed) and on Claude Platform on AWS, so a company using either should check how access works there before planning its workspaces.